Diego maintains an internal dashboard that records token consumption for each Claude call. His team's Python client continues unfinished replies with extra requests, and he wonders whether he must add up those hidden requests himself. He has also noticed that a few rows look too low.

With `BetaAutoResumeMiddleware`, the beta middleware in the Anthropic Python SDK that resumes turns that stop early, `usage` is already the total of the turn. For an ordinary turn he logs it once and does no summing.

The low rows may come from the exception. If more than one model served the turn, `usage` covers only the last model. In that case `usage.iterations` covers all of them, so his dashboard should read `usage.iterations` whenever it needs figures for every model that took part in a turn.